The Configuration Interaction Audit in the Claude Security plugin for Claude Code (stage 3 of the attack-surface-analysis skill) rests on a distinction about who is at fault. When one option is misconfigured, the audit calls that an operator error. When two options that are each reasonable silently disable enforcement together, it calls that a product defect. Its stated reason is that "no operator can be expected to know the cross-product of every option against every other."